**I searched for an `interrupted` stop reason in Claude Managed Agents and found nothing. How does an interrupted turn end, then?**

It ends like any other turn. After the agent applies the interrupt, Claude Managed Agents (beta) puts the `user.interrupt` event on the stream and closes the turn with `session.status_idle`. That idle event's `stop_reason.type` is `end_turn`, the same value as a turn that completed on its own. The `user.interrupt` event on the stream is what shows that the turn was cut short.

The idle event is not guaranteed, though. If the agent has workflow runs open, the interrupt ends none of them. A run that is still running can keep the session `running`, so `session.status_idle` might not arrive, and code that blocks on it should allow for that.